Bigdata.com's Claude marketplace listing includes three document tools: `bigdata_upload_document`, `bigdata_list_documents` and `bigdata_fetch_document`. Alongside them it lists `bigdata_list_tags`, `bigdata_list_connectors`, `bigdata_help` and `bigdata_mcp_instructions`. The name `bigdata_list_documents` uses the plural `documents`, while the names of the upload and fetch tools end in the singular `document`.